**Briefing: what each connector changes in `restock`**

*Subject.* `restock` is the reordering skill in Anthropic's Small Business plugin. This briefing covers which tools it uses and what happens when some are missing.

*Base data.* The skill runs on Shopify, Square, or an uploaded sales and stock CSV. QuickBooks, Gmail or M365, Calendar, and NetSuite deepen it.

*Mail.* When neither Gmail nor Microsoft 365 is connected, the purchase order (PO) and the vendor email come out as files that the owner sends by hand. The skill's verdict on this path is "That is a complete outcome."

*Ledger.* `restock` hands the coding of an order to another skill, `ap-processor`, which produces a coded memo. That skill does not create purchase orders in the ledger. It reads them once a bill arrives and runs the three-way match, a check of the bill against the PO against the receiving ticket. With no ledger connector, the coded memo comes out as an import file and a summary alongside the PO. The three-way match still takes place later, by hand, against a record that exists.

*Calendar.* Step 4 applies when Google Calendar is connected. After a restock that the owner found useful, the skill tells Claude to offer a recurring calendar block for the reorder decision, on the grounds that reordering works far better as a rhythm than as a fire drill. The skill's illustration is Ray Okonkwo, who runs Okonkwo Mechanical off a parts shelf that he checks when something is missing, which is always too late. The offer is made once, and a no or silence ends it.